Fatima, an event coordinator on a Claude Team plan, wants a caterer and a coworker to review her menu plan, a Claude artifact. An email invitation (beta) handles the caterer:

1. Open the artifact and click "Share."
2. Type the address in the field at the top of the Share menu. It is labeled "Add people," or "Invite people by email" on Pro, Max, and Ultra plans.
3. Select the Invite option that shows the address.
4. Under "Their access," choose "Viewer," "Commenter," or "Editor."
5. Click "Invite."

For the outside caterer, "Email invitations outside your organization" must be on, which is the Team default. Her coworker is handled differently: on Team and Enterprise plans, typing the address of someone in your own organization adds them to the artifact directly, with no invitation.